`prompts/list` is the JSON-RPC 2.0 request a Model Context Protocol (MCP) client sends to retrieve the prompt templates a server makes available. The operation supports both pagination and caching. For pagination, `params` can hold an optional `cursor`:

```json
{
  "jsonrpc": "2.0",
  "id": 1,
  "method": "prompts/list",
  "params": {
    "cursor": "optional-cursor-value"
  }
}
```

This example omits `_meta` for brevity; under specification version 2026-07-28, the request MUST include the required `_meta` fields.